**Q: Our tag shows as "Cost code" in the claude.ai UI. What string goes in the API request?**

Use `cost_code`. That string is the tag key, which identifies a project tag in the Usage and Cost Analytics API's beta reports for Claude Enterprise. To derive it, find the tag's name on the tags page under **Organization settings** in claude.ai, convert it to lowercase, and swap every space for an underscore. The key then goes inside the brackets of the group-by value:

```python
group_by=["tags.claude_project[cost_code]"]
```

That line is the `group_by` argument of a Python SDK cost report request, and it groups cost by the tag's values.